Claude Academy's Claude Code page includes an entry labeled "For admins and IT." It is aimed at people deploying Claude Code, Anthropic's agentic coding tool, across an organization. The entry leads to guides covering three areas of an organization-wide deployment: setup, governance, and rollout.